# Comparison: the scvi-tools 0.x and 1.x APIs

The 1.x release of scvi-tools introduced breaking changes. The scvi-tools environment reference in Anthropic's Bio-Research plugin, `environment_setup.md`, labels the 0.x API deprecated and the 1.x API current. It compares them on three operations, where `adata` is the dataset variable.

| Operation | 0.x (deprecated) | 1.x (current) |
|---|---|---|
| Set up data | `scvi.data.setup_anndata(adata, ...)` | `scvi.model.SCVI.setup_anndata(adata, ...)` |
| Register data | `scvi.data.register_tensor_from_anndata(...)` | Built into `setup_anndata` |
| View the setup | `scvi.data.view_anndata_setup(adata)` | `scvi.model.SCVI.view_anndata_setup(adata)` |

Setup moved from the `scvi.data` module to the model class, and each model has its own method. Two models differ from the `scvi.model.SCVI.setup_anndata` shape. MultiVI uses MuData, so it calls `setup_mudata` on `mdata`. veloVI is found under `scvi.external`.

```python
scvi.model.MULTIVI.setup_mudata(mdata, rna_layer="counts", atac_layer="counts")
scvi.external.VELOVI.setup_anndata(adata, spliced_layer="spliced", unspliced_layer="unspliced")
```

To learn which API is installed, the reference evaluates `hasattr(scvi.model.SCVI, 'setup_anndata')`. A true result means 1.x. A false result means the deprecated 0.x API, and the check prints a warning to upgrade.

The reference also lists minimum versions, each with a reason:

- scvi-tools 1.0.0 is required for the current API.
- scanpy 1.9.0 brings "HVG selection improvements".
- anndata 0.9.0 has improved MuData support.
- torch 2.0.0 offers performance improvements.
- mudata 0.2.0 is required for MultiVI.
- scvelo 0.2.5 is required for veloVI.

For reproducibility it advises pinning versions, with this command:

```bash
pip install \
    scvi-tools>=1.0.0 \
    scanpy>=1.9.0 \
    anndata>=0.9.0 \
    torch>=2.0.0
```